Tobiah manages a small bakery and wants to give part of a holiday week's takings to charity through his AI assistant. Finding a donation add-on in the Claude marketplace, he assumes that its presence there means Anthropic has checked how it works.

The listing for Fundraise Up for Donors, the plugin that lets an assistant find nonprofits on the Fundraise Up platform and start a donation through their checkout, says otherwise. It carries this warning: "Only use plugins from developers you trust." The reason given is that Anthropic does not control which tools developers make available, and it cannot verify that those tools will work as intended or that they won't change. Tobiah therefore has to decide for himself whether he trusts the plugin's developer before adding it to Claude.